**`ping` and `ui/resource-teardown` in MCP Apps**

`ping` and `ui/resource-teardown` are requests that a host sends to an MCP App widget. `ping` is a liveness check, while `ui/resource-teardown` asks the widget to clean up before it is unmounted. A minimal `postMessage` bridge written in place of the `App` class from `@modelcontextprotocol/ext-apps` silently drops both. On claude.ai on the web and Claude iOS, a bridge that ignores them loses nothing.